Anthropic's "How to prepare for AI-driven code modernization projects" treats the modernized codebase as one output among several. The others are the workflow that produced it, a written certificate for what counts as correct, a promotion policy (the review path to production) that the organization's change-management process has already accepted, and an evidence trail for every change that landed. The guide recommends codifying the playbook as a reusable asset so the pattern is already in place for the next upgrade or rewrite.